`meeting:master` covers livestreams and templates within its role as the Zoom classic OAuth scope for a sub account's user meetings. The Zoom plugin's reference in anthropics/knowledge-work-plugins lists three livestream APIs under it: Get livestream details, Update a livestream and Update livestream status. Two template APIs accompany them, List meeting templates and Create a meeting template from an existing meeting.